**Q: How do I register a prompt on a Python MCP server?**

Use the `@mcp.prompt` decorator. In a Python MCP (Model Context Protocol) server, you apply it to a function, and that function becomes the implementation of the prompt.

One example is a prompt named "format", implemented by a function called `format_document`, that rewrites a document in Markdown. The prompt's name and the function's name differ here. Clients request the prompt as "format", while `format_document` is the function that produces its content.

Once the prompt is defined, a client can request it at any time. Any arguments the client provides, such as a `doc_id` identifying the document, are passed to the decorated function as keyword arguments, and the function uses them to customize the prompt.